**Q: I run my own MCP client in Python. How do I let Claude call that server's tools without writing a tool loop?**

Use `async_mcp_tool`, one of the Anthropic Python SDK's client-side helpers for the Model Context Protocol (MCP). It converts each MCP tool into a Claude API tool, and the SDK's beta tool runner executes the calls automatically. Given an initialized MCP session named `mcp_client`, run this inside an async function:

```python
from anthropic.lib.tools.mcp import async_mcp_tool

client = AsyncAnthropic()

tools_result = await mcp_client.list_tools()
runner = client.beta.messages.tool_runner(
    model="claude-opus-5-6",
    max_tokens=1024,
    messages=[
        {"role": "user", "content": "What tools do you have available?"},
    ],
    tools=[async_mcp_tool(tool, mcp_client) for tool in tools_result.tools],
)

final_message = await runner.until_done()
```

Awaiting `runner.until_done()` gives you the final message. The helpers ship in the `mcp` extra (`pip install "anthropic[mcp]"`), which needs Python 3.10 or later.